Marisol runs a small bakery and has a folder of files: some workbooks, some comma-separated exports from her till. She wants to know whether an agent she found on GitHub can build her a new costing sheet, fix an old one without breaking its sums, and refresh the numbers.

The Excel demo agent in Anthropic's claude-agent-sdk-demos repository includes a skill named `xlsx`, stored at `excel-demo/agent/.claude/skills/xlsx/SKILL.md`. It covers spreadsheet creation, editing and analysis for files such as .xlsx, .xlsm, .csv and .tsv. Its description lists five uses: creating new spreadsheets with formulas and formatting, reading or analyzing data, modifying existing spreadsheets while preserving formulas, data analysis and visualization in spreadsheets, and recalculating formulas. Her new costing sheet falls under the first use, the old sheet under the third, and the refresh under the fifth.